On a Team or Enterprise plan, your organization may be able to reach research you move into Claude, with data exports being one way, because the work is kept in the organization's account. Apart from that, the work stays private to you until you choose to share it. These visibility rules cover the projects you add to Claude from the standalone Claude Science app.